`CronCreate`, `CronDelete`, and `CronList` make up the cron tools in Claude Code, and `TaskCreate`, `TaskGet`, `TaskList`, and `TaskUpdate` make up the task tools. Claude Code narrows the tools that subagents inherit from the main conversation, but one kind of agent additionally holds on to all seven of these. Those agents are the teammates in agent teams.